**Confused newbie: my Claude Managed Agents session stopped and is waiting on me, but the tool's policy is `auto`. I thought that one never asks.**

It sometimes does. Under `auto` the server evaluates each tool call, and when it reaches no determination, the session pauses exactly as it does under the `always_ask` policy. You answer with a `user.tool_confirmation` event:

```json
{ "type": "user.tool_confirmation", "tool_use_id": "sevt_abc123", "result": "allow" }
```

Set `tool_use_id` to the event ID of the tool-use event that triggered the pause. It starts with `sevt_`; a `toolu_` ID is the wrong value here. Use `"result": "deny"` to refuse the call. An application that uses `auto` therefore still needs code that handles confirmations.